The Tines plugin, according to its listing in the Claude marketplace on claude.com, is for building custom MCP servers securely in Tines. MCP stands for Model Context Protocol. The listing puts the purpose in one sentence: "Build custom MCP servers securely in Tines." The word "securely" is the listing's own description of how those servers get built.